`skipDangerousModePermissionPrompt` records that you accepted Claude Code's warning about `bypassPermissions` mode. The first time you start an interactive session with that mode enabled, a dialog asks you to accept responsibility for actions taken without permission checks. If you accept, Claude Code sets the key to `true` in `~/.claude/settings.json`, and later sessions skip the dialog. If you decline, Claude Code exits. Non-interactive mode shows no dialog.